Before many agents begin translating files, an engineering manager wants to review the evidence himself, and he wants certainty that silence won't be read as a yes. Anthropic's Claude Code Migration Kit covers this with sign-off gates, described in its `CLAUDE.md`.

When a prompt says "stop and show me" or "no fan-out until I sign off," the phase is over. The file instructs Claude to return the evidence and exit, and it says plainly: "Do not proceed on inferred approval." The manager reviews what came back and re-invokes the next phase himself.

Stopping costs nothing, according to the kit, because work queues live on disk. A unit counts as done when its output file exists at the path the naming rules dictate, so the next phase does not depend on what an earlier conversation remembered.